**Status `2`: `axt-verify` usage and configuration errors**

Exit status `2` tells a scheduler that `axt-verify`, the verifier for the Access Transparency transparency log (beta), was invoked or configured incorrectly. Four causes produce it: a flag is missing or malformed, `ANTHROPIC_COMPLIANCE_ACCESS_KEY` is not set, the API rejects the key with `401` or `403` before any checkpoint has verified, or the state file is unreadable or belongs to a different origin (the string that identifies one organization's log). The key is supplied through the environment:

```bash
export ANTHROPIC_COMPLIANCE_ACCESS_KEY="<your Compliance Access Key>"
```